Saying "Show me that lesson" to Claude with the Claude Academy connector enabled usually brings up an interactive card holding the item and its images, sometimes after Claude asks permission. Not every app can display the card. Where it is unsupported, the user gets the item's text and a link to academy.claude.com, matching what the `get_content` tool returns. A course, lesson, tutorial, or use case can be displayed this way, one at a time, by the `show_content` tool.